Eight near-identical request functions clutter the codebase of a pet-boarding scheduler, where they manage the care instructions uploaded for its agent and the revisions of those instructions. The maintainer suspects a pattern would shrink them.

Claude Platform's Skills API has that pattern. The instructions are custom skills for Claude Managed Agents, the revisions are versions, and both levels offer the same four verbs: create, list, get and delete.

| Level | Collection path (`POST` creates, `GET` lists) | Single-item path (`GET` fetches, `DELETE` removes) |
|---|---|---|
| Skills | `/v1/skills` | `/v1/skills/{id}` |
| Versions | `/v1/skills/{id}/versions` | `/v1/skills/{id}/versions/{version}` |

One small class that takes a collection path can generate the method and URL for all four verbs. The maintainer instantiates it with `/v1/skills` for skills and with `/v1/skills/{id}/versions`, with a skill ID filled in, for versions. Appending the item's identifier to either collection path gives the single-item path.